**Tiny prompt, thousands of input tokens**

*My first test with Claude's browser use tool was a one-line prompt on Claude Sonnet 5, and `usage` showed well over six thousand input tokens. Is something being duplicated?*

Nothing is duplicated. Putting this entry in the `tools` array of a Messages API request has a cost of its own:

```json
{"type": "browser_toolset_20260801"}
```

With the default members (the individual tools inside the toolset, such as `navigate` and `read_page`), the entry adds roughly 6,600 input tokens per request. Claude Sonnet 5 comes in at about 6,670, and each of the other supported models at about 6,610. Those tokens pay for the member tool definitions and the tool use system prompt. Your prompt is counted on top of that.